About 15 minutes was enough for one manufacturer's owner to build a reconciliation tool for a factory the company had newly acquired, Anthropic's Lina Ochman reported in her Claude SMB Tour article of September 10, 2026. At the same company, the IT director moved from paper production schedules to live dashboards in days instead of months. The business is Liberty Trailers, an Indiana trailer maker with three plants, owned by Mike Teso.